# Choosing between `sandbox_path` and `s3_mount` skills on Amazon Bedrock

In Claude Managed Agents on Amazon Bedrock, the beta Create Agent endpoint takes an optional `skills` array of at most 20 folders of skills. Each folder is declared in one of two ways, and either way the session's agent needs the `read` tool enabled.

**Choose `sandbox_path` when the skills sit in a folder in the session's sandbox.**

```json
{"type": "sandbox_path", "path": "/opt/skills"}
```

The `path` is absolute and limited to 1024 printable ASCII characters. It may contain neither a ".." segment nor a template variable. Sessions write to `/mnt/memory`, so that folder and everything beneath it are off limits.

**Choose `s3_mount` when the skills are kept in S3.**

```json
{
  "type": "s3_mount",
  "s3_uri": "s3://example-skills/shared/",
  "region": "us-east-1",
  "mount_path": "/mnt/skills"
}
```

The folder appears read-only at `mount_path` each time the sandbox starts. This option has more preconditions. S3 folders and files must be turned on for your account; if they are not, any request naming the entry gets a 400 error and you should ask your AWS contact. The sandbox's execution role, which is separate from the role in the agent's `execution_identity`, must be able to list and read the folder. The session's environment must also be an AgentCore Runtime on platform version V2, or an endpoint of one, with an image that can mount S3 folders.

The path rules differ as well. A `mount_path` has to be under `/mnt/` and may use only letters, digits, `.`, `_`, `-` and `/`. Empty, "." and ".." segments are not allowed, nor is a trailing `/`. The whole path can reach 1024 characters and each segment 255. Both `/mnt/workspace` and `/mnt/memory` are excluded, along with anything under them.